Fatima is the Owner of an Enterprise organization and wants every engineer to use a verified device when steering desk sessions remotely. Several engineers have sessions running right now.

Trusted Devices, off by default, covers Claude Code Remote Control for every member of a Team or Enterprise organization. Before turning it on, she tells members what changes. Sessions that start afterward need an enrolled browser, phone, or desktop app to connect. Sessions already running aren't fully protected and can disconnect from Remote Control, and members who see `Trusted devices now required` start a new Remote Control session.

She then goes to **Organization settings > Capabilities > Remote sessions** (claude.ai/admin-settings/capabilities) and turns on the **Require trusted devices** toggle. While trusted devices are required, Remote Control isn't available to a developer who has `DISABLE_TELEMETRY` or `DO_NOT_TRACK` set.